**My Claude Code memory cap isn't taking effect**

*Q: I set `CLAUDE_CODE_TOOL_MEMORY_LIMIT` on Linux, but commands clearly aren't capped. I fixed some system settings mid-session and still nothing. What am I missing?*

Claude Code (v2.1.233 or later, Linux and WSL) enforces this limit through a memory cgroup. If the cgroup can't be set up, commands simply run uncapped. Start with `claude --debug`, and the debug log will give the reason.

The second catch is timing. Once the first process Claude Code starts has turned the cap on, or off because of an off value or a failed cgroup setup, that outcome stays fixed until relaunch. A changed value, a removed value, or a repaired setup applies only after you launch `claude` again.